**Do errored attempts count as zeros in the mean?**

*Some attempts in my Claude API eval hillclimb errored out and a few were truncated. I've always averaged failures in as 0. Same on the custom results page?*

Not here. Errored and truncated attempts are counted and displayed beside the means, and they are never included in them. Compute means the way the report builder does: per case over the reps (repeated attempts) whose status is ok, then over cases. That keeps your page in agreement with `report.html`. Derive the failure counts from the run's files, such as `results.jsonl` and `errors.jsonl`, instead of typing them in, and print them next to the score they accompany.